# Worked example: why a Claude Tag workspace stayed on

An Enterprise admin launches Claude Tag, Claude working in Slack channels, for a single workspace called Engineering. Weeks later she turns off Enable Claude Tag in Slack on the Slack page, the organization-wide root scope, and expects every channel to go quiet. Engineering's channels keep getting answers.

The cause is the workspace's own switch. On the Enterprise plan, launching setup for a single workspace turns that workspace's switch on, and a workspace or channel with its own On setting ignores an Off above it.

She has two reasonable fixes:

- Turn off Enable Claude Tag in this workspace, which stops Claude Tag there.
- Make Engineering follow the Slack page again, either by clicking the Use inherited setting link under its switch, or by setting its Claude Tag version under Advanced back to Inherit while the switch is on. A byline reading "Inherited: On" or "Inherited: Off" shows what the parent passes down until someone sets the switch directly.

A colleague suggests Disconnect, found under Connected workspaces on the Slack page's General tab. That is a much heavier action: disconnecting begins deleting the workspace's Claude Tag data immediately, and only the access bundles are described as staying. She picks the inherited setting, so the Slack page's switch now governs the workspace.

A Team-plan admin would normally meet a simpler layout. That plan usually shows one Enable Claude Tag in Slack switch on the Slack page (Enable Claude Tag on Default Slack on the earlier admin page) with no per-scope switches, apart from some exceptions. Flipping it turns Claude Tag on or off in the channels of every connected workspace at the same moment.